A checkout test has started failing, and Tomás, a backend developer covering for an absent tester, does not know where to begin. He needs to see which checks exist, run them again, work out what went wrong, and ideally get a hint about the repair.

The BrowserStack plugin in the Claude marketplace is aimed at that whole sequence. According to its listing, the plugin lets users manage test cases, execute manual or automated tests, debug failures, and get suggested fixes. Those four abilities match Tomás's four needs in order. He can look through the existing test cases, execute the tests again whether they are manual or automated, debug the failure, and then ask for a suggested fix. He starts by choosing Add to Claude on the BrowserStack listing.